`agent.custom_tool_use` is the Claude Managed Agents event through which an agent calls a custom tool, whose result the client application sends back. The event's `evaluated_permission` gates execution and has to be checked first. When the value is `ask`, the call needs a confirmation, and the tool runs only after that confirmation. When the value is `deny`, the client neither runs the tool nor answers the call. A client built on the Anthropic Java SDK (beta, under `client.beta()`) applies this check before sending any custom tool result.